Daniel, a systems administrator, added a temp file to his Claude Code bottom bar script so that git would run less often. To keep his sessions apart, he put `$$` in the filename. Git still runs on every update.

The bar is the Claude Code status line, and process-based identifiers are the wrong key for its cache. `$$` in Bash, `os.getpid()` in Python and `process.pid` in Node.js all change on every status line invocation. Each run therefore looks for a differently named file, finds nothing, and repeats the slow work, which defeats the cache. Daniel should use `session_id` from the JSON that Claude Code sends on stdin, since it is stable for a session's lifetime and unique per session:

```bash
input=$(cat)
SESSION_ID=$(echo "$input" | jq -r '.session_id')
CACHE_FILE="/tmp/statusline-git-cache-$SESSION_ID"
```